**Summarizing a very large first prompt**

When one very large first prompt dominates a Claude Code session, that prompt used to be left out of the summary during recovery. Version 2.1.281 changed the handling so that the prompt gets summarized separately, on its own. The improvement applies to Claude Code's recovery from "Prompt is too long".